A shell script inside a warehouse-picking agent's sandbox cannot reach the company's inventory server, which also hosts the agent's tools over MCP. The developer turns on the MCP-related network switch and expects the script to connect.

On Claude Managed Agents (beta), that switch does not help the script. The setting is `allow_mcp_servers` (Java: `allowMcpServers`; PHP: `allowMCPServers`; C#: `AllowMcpServers`; Go: `AllowMCPServers`), part of a `limited` cloud environment. Managed Agents makes its connections to MCP servers from Anthropic's servers, so the setting opens no host to code in the sandbox.

Off is both the default and the recommended state, so the developer should restore it. The inventory server's host goes in `allowed_hosts` instead. That entry lets the MCP server pass the check that runs at session creation when the setting is off, and it also makes the host reachable from sandbox code.